# Troubleshooting: new approval prompts while planning in Claude Code

**Symptom.** In plan mode, where Claude researches and proposes changes before starting, Claude Code now asks you to approve shell commands that used to run after an automatic review.

**Background.** When auto mode is available and `useAutoModeDuringPlan` is on, its default, the auto mode classifier (a model that reviews actions for you) handles planning commands other than some critical-path removals. Interactive terminal sessions with bypass permissions available follow a different rule.

**Likely cause.** From February 16, 2027, in Claude Code v2.1.348 or later, prompts can replace that review. Check whether any of these describes your session:

- It runs on a cloud provider such as Amazon Bedrock, or through a Claude apps gateway.
- Feature-flag fetching is turned off by an environment variable set outside the repository's settings files.
- It is a VS Code extension session with VS Code's telemetry setting off.

**What to expect.** Commands the classifier would have reviewed come to you for approval. Built-in read-only commands can run unprompted, as can commands that an allow rule approves. Entering plan mode from `dontAsk` mode gives a different result: Claude Code denies the commands that need approval.

**When this isn't the cause.** The change doesn't apply if you entered plan mode directly from auto mode, if nothing can answer a prompt in your `-p` or Agent SDK run, or if the session is a cloud scheduled task or a Desktop scheduled task that nobody has joined. These exemptions don't hold when plan mode was entered from `dontAsk` mode.